**Showing the record behind an answer**

Beneath each question, a pub-quiz generator prints the encyclopedia entry it was based on. To obtain that entry, the backend queries the remote trivia server a second time after Claude has already used it.

The extra query can go. With the Claude API's MCP connector (beta), the output of a tool on a remote Model Context Protocol (MCP) server arrives in the same Messages API response, as an `mcp_tool_result` block:

```json
{
  "type": "mcp_tool_result",
  "tool_use_id": "mcptoolu_014Q35RayjACSWkSj4X2yov1",
  "is_error": false,
  "content": [{ "type": "text", "text": "Hello" }]
}
```

`tool_use_id` matches the `id` of the `mcp_tool_use` block that made the call. `content` is an array of `text` blocks, joined by `image` blocks when you get images from MCP tools, which requires `mcp-client-2026-11-21` as the only MCP beta header. An image reaches Claude before your code can inspect it and can contain text meant to steer Claude, so connect only servers you trust.